Improving caching on the Claude API starts with knowing what share of input tokens comes from the cache. The Claude Console reports that share as a percentage called the cache rate. Of the two rate limit charts on the Usage page (platform.claude.com/spending/api-usage), the one that includes the cache rate is **Rate Limit - Input Tokens**.